The `portfolio-rebalance-review` skill in Anthropic's Claude for Financial Advisors plugin does not assume where a household's portfolio data is kept. Depending on the firm, it can live in the portfolio platform (Orion Connect, Addepar or Envestnet/Tamarac) or in the custodian, for example Schwab. The skill therefore tells Claude to look for each platform's tools by the platform's own name to see which are actually connected, and not to guess at tool-name prefixes.